A company that cares about sounding like itself in every support chat faces a difficulty with human teams, whose members might each communicate in their own style. Claude offers a way to address this, since it can be instructed to reflect the brand's tone and values consistently. In Anthropic's list of reasons to automate part of customer support with Claude, this indicator is named "consistent brand voice."